**One-step cleanup after an SSH settings folder swap**

Cleanup after replacing the settings folder for Claude Desktop SSH remote sessions takes a single command when the leftover turns out to be a link rather than a real folder. There is no ownership change, unmounting or recursive delete in that case. Root on the host confirms the link with `ls -ld /etc/claude-desktop-ssh.old`, then removes it, taking care that the path has no trailing slash:

```bash
rm /etc/claude-desktop-ssh.old
```